**From empty template to checked Income Statement: the sequence in the 3-statement-model skill**

The 3-statement-model skill is part of the model-builder plugin in the anthropics/financial-services GitHub repository from Anthropic. It takes Claude through an Excel template of linked financial statements in a set order. This timeline follows Steps 1 to 4, using the Income Statement for the last of them.

**Step 1, before any data is entered.** Claude analyzes the template's structure.

**Step 2, filling in data without breaking formulas.** Claude identifies the designated input cells, enters historical data first and verifies the formulas for those periods. Assumption drivers that feed the forecasts come next, followed by a review of the calculated outputs. Any formula cell that must change has its original formula documented beforehand.

**Step 3, validating formulas.** Six integrity checks apply before outputs are relied on. Claude traces precedents (the cells a formula reads) and dependents (the cells an input flows to). It steps through complex calculations with Formulas → Evaluate Formula and looks for hardcoded values in projection formulas, which should reference assumptions. It also tests with simple known values and confirms that the same logic holds across all projection periods.

**Step 4, quality checks by sheet.** On the Income Statement, Claude confirms the following:

- Historical revenue agrees with source data.
- Expense lines add up to reported totals.
- Gross Profit, EBIT, EBT and Net Income calculate correctly.
- The tax calculation handles losses correctly.
- Forecast drivers point to the assumptions tab and contain no hardcodes.
- Changes from period to period are directionally reasonable.